A parks department books picnic shelters through a desktop program, driven by an agent on Amazon Bedrock with Claude Opus 5.5 and `computer_20251124`. When its developer points the same request at Google Cloud, a 400 comes back.

For computer use with Claude Opus 5.5, the platform decides. The Claude API and Google Cloud accept only the computer toolset and return a 400 for `computer_20251124`, while Amazon Bedrock still accepts that earlier tool.

Moving means changing the request and the agent loop. The tool entry becomes `{"type": "computer_toolset_20260801"}`, with no `name`, display dimensions or beta header. Actions come from each `tool_use` block's `name`, and each `tool_result` echoes `"toolset_name": "computer"`.

Claude Opus 5 accepts both forms, so he can test these changes there before switching models. The old and new forms go in separate requests, because they can't share one.